**How are MCP extensions meant to be discoverable? Can the core spec just paste in an extension's text?**

It shouldn't. SEP-2133, the Final-status Model Context Protocol proposal created 2025-01-21, planned a new page at modelcontextprotocol.io/extensions, still to be created at that time, with links to each extension's specification.

The core specification MAY also link to relevant extensions where appropriate. For instance, the authorization page could link to the `ext-auth` extensions. Two conditions apply: the extensions MUST be clearly advertised as optional, and the references SHOULD be links only rather than copies of specification text. Because SEP-2133 is a record of the design as accepted, see the current specification for later changes.